# Comparison: `cma-mcp` and `mcp-server-typescript`

Anthropic's Managed Agents MCP server example has had two homes. The old version was `managed_agents/cma-mcp` in anthropics/claude-cookbooks, and the current one is `managed-agents/mcp-server-typescript` in anthropics/claude-quickstarts. The table sets four of their configuration differences side by side.

| Setting | Old `cma-mcp` | Current `mcp-server-typescript` |
|---|---|---|
| Bearer token variable | `CMA_MCP_TOKEN` | `MANAGED_AGENTS_MCP_TOKEN` |
| Address the HTTP server listens on | Every interface | `127.0.0.1` by default |
| Agents the token reaches | Every agent in the workspace | Every agent, unless `ALLOWED_AGENT_IDS` is set |
| Creating the environment | Inline `--config` command | `environment.yaml` and the `ant` CLI |

The first three rows carry conditions. The current token must have at least 32 characters, and the HTTP server refuses to start without one of that length. Serving the current HTTP server from an address other than `127.0.0.1` takes two settings: `HOST` is set, and the public hostname is listed in `ALLOWED_HOSTS`. A request that carries any other `Host` header is refused.

`ALLOWED_AGENT_IDS` has no counterpart in the old version. Its value is a comma-separated list, and setting it limits the server to the listed agents. Left unset, it changes nothing from the old behavior.

The last row is a replacement. The inline `--config` command no longer exists in the current version, and `environment.yaml` holds the definition that the `ant` CLI uses to create the environment.

Readers who want to check the left-hand column against code can use commit `6b671ef` of claude-cookbooks, which holds the last version that lived there.